A developer at a game studio is writing a nightly script that copies role definitions from the company's Claude Enterprise organization into a team wiki. She already knows that reading groups takes `read:rbac_groups` and assumes roles need a similar dedicated scope.

They do not. The three Admin API reads for custom roles (named permission sets in a Claude Enterprise organization) all accept `read:members`, the scope also used for member and invite `GET` requests:

- `GET /v1/organizations/rbac_roles` lists roles.
- `GET /v1/organizations/rbac_roles/{rbac_role_id}` returns one role.
- `GET /v1/organizations/rbac_roles/{rbac_role_id}/permissions` lists what a role grants.

An organization-level Enterprise Admin API key works for all three, and the catalog that comes back belongs to her own organization. A key with the read-only `read:org_audit` scope can call these `GET` endpoints as well.